An agency built a product-tagging service on the Claude API with up-front reasoning switched off. Its next client buys everything through Microsoft Foundry, and the developer wonders whether that setting will survive the move.

It will be available there. Turning off thinking is stable on the Claude API, Amazon Bedrock (bedrock-runtime included), Claude Platform on AWS, Claude Models on Google Cloud in both the Anthropic managed and Google managed forms, and Microsoft Foundry.

Each of those platforms applies the same model rules. Claude Sonnet 5.5 takes the thinking type `between_tools`, Claude Haiku 5.5 and Claude Opus 5 take `disabled`, and all three need `high` effort or lower for it. The agency keeps the thinking type that matches its model.

The feature is also eligible for zero data retention (ZDR), with the exception that restrictions apply to Covered Models.